**Choosing between code the model calls and code the SDK calls**

Some code should be available for the model to invoke mid-turn, so the model has to know that it exists. The Claude Agent SDK handles that case with a tool. Other code should run at a lifecycle event, for instance when a user message is about to be sent, with the SDK making the call and the model never seeing the function. Code of this second kind is a hook.